A newsroom's tooling developer has a spreadsheet of Slack IDs, such as `T01ABCD2EFG` for the workspace and `C05HJKL6MNP` for the sports desk channel. The editors want Claude's behavior changed in that channel, but the update call expects a different kind of identifier.

The Claude Tag API, which manages Claude's settings in Slack, has its own channel IDs that begin with `slch_`. The API is in beta and limited to Claude Enterprise organizations. To get from Slack's IDs to the `slch_` ID, list channels and filter by both Slack values. In the Python SDK, with an Enterprise Admin API key in `ANTHROPIC_API_KEY`:

```python
client = anthropic.Anthropic()

page = client.beta.organization.claude_tag.slack_channels.list(
    slack_workspace_id="T01ABCD2EFG",
    slack_channel_id="C05HJKL6MNP",
)

for channel in page.data:
    print(channel.id)
```

Matches arrive in `page.data`. Save `channel.id`, since it's the value to send when updating the channel's settings.